**Writing a change ticket for the tail end of an MCP tunnel connect token rotation in Claude Enterprise. I was going to list "delete old Kubernetes Secret", then "revoke token". Right order?**

Swap them, and add a precondition. Nothing in the cleanup starts until no install of the tunnel stack uses the old connect token. Once that holds, the ticket has two steps:

1. An Owner (Owner or Primary Owner) revokes the old token in claude.ai.
2. You delete the old Secret in each cluster that received a new Secret, using the name that you recorded during the switch.

Add one warning to the ticket as well: after the revocation, nobody should roll back to a revision that names an old Secret.